Whenever the Claude API answers with a 429, a comic-lettering tool sleeps for a hard-coded two seconds and tries again. Sometimes that works, and sometimes the second attempt fails just like the first.

The API often states how long to pause. The `retry-after` response header is the number of seconds to wait until the request can be retried, and earlier retries might fail. Replacing the fixed sleep with that value fits the wait to the situation.

The header is not always present, so the tool needs a branch for its absence. A 429 caused by reaching the monthly spend cap, the most an organization can spend on the API in a calendar month, never carries `retry-after`. Other 429 responses can lack it too, which means a missing header doesn't prove that the cap was reached.